**The opening sections of the SEP-2149 charter template**

The charter template in SEP-2149, the Final Model Context Protocol (MCP) governance proposal created 2025-01-15, begins with Group Type, which states whether the group is a Working Group (WG) or an Interest Group (IG). Next is the Mission Statement, a 2-3 sentence summary of purpose. It articulates the problem space being addressed and why cross-cutting collaboration is needed. A WG adds the concrete deliverables it will produce, while an IG describes the discussions and knowledge-sharing it will facilitate. The SEP reflects the template as accepted.